**Q: Our collector stopped getting Claude Code telemetry after we moved sessions behind the self-hosted Agent Proxy. We've always exported with `grpc`. How do I get the data flowing again?**

Switch the export to HTTP, because Claude Code's `grpc` telemetry export fails through the self-hosted Agent Proxy (public beta). Set two variables for the sessions, replacing the placeholder with your collector's HTTP endpoint:

```bash
export OTEL_EXPORTER_OTLP_PROTOCOL=http/protobuf
export OTEL_EXPORTER_OTLP_ENDPOINT="<your collector's HTTP endpoint>"
```

The variables alone aren't enough, since a request to a host that nothing allows is refused. Allow `POST` to the collector's host and port in a Claude Tag bundle, a named set of access such as connectors and allowed domains, and make sure that bundle applies to the sessions sending the telemetry.